A Claude Enterprise organization's own OpenTelemetry collector can miss traces and diagnostic logs from the Claude for M365 add-in in Excel, PowerPoint, Word, or Outlook. Anything sent before the add-in receives its collector settings from the Claude admin console goes to Anthropic's collector instead. When the first read and all three retries fail, your collector gets none of it until a later read works, which is usually at the next load. On the way to Anthropic, prompt and tool content is removed by the allowlist filter.